Jonas is hand-writing a helper for an API feature that hasn't shipped yet. One morning the branch he built on has different history from the day before, and he needs to move his commits onto the new version.

The CLAUDE.md file of `anthropic-sdk-typescript` covers this under the rules the Claude SDKs and the CLI share. An unreleased API feature has its own branch, and hand-written work for that feature targets it. Those branches get force-pushed, which is what changed the history beneath Jonas's work. The file says to rebase this way:

```sh
git rebase --onto <new-base> <old-base-sha>
```

Jonas fills in `<new-base>` with the feature branch as it now stands and `<old-base-sha>` with the commit his work was originally built on. His pull request continues to target the feature's branch.